**Q: A teammate says Zoom deprecated JWT, so our Meeting SDK signatures have to go, and that each bot needs a ZAK from someone attending the call. Is that true?**

Neither claim holds, and the Zoom plugin's bot-authentication reference lists both as common mistakes. Only the JWT App Type, a Zoom app type for REST API authentication, is deprecated. JWT signatures, which are generated from your SDK credentials, are not, so Meeting SDK apps keep using them.

A ZAK (Zoom Access Key) token also does not have to come from a meeting participant. Any Zoom account's ZAK works, so a single service account is enough for all your bots.